**Pairing session transcript: the Console credential and the API credential disagree**

Two engineers compare staging and production for a product built on Claude Managed Agents (beta). Both use an `environment_variable` vault credential, whose secret replaces an opaque placeholder when a request leaves the sandbox.

**Priya:** The secret and the allowed host are identical. Staging authenticates, and production gets rejected by the vendor.

**Tomás:** How was each one created?

**Priya:** Staging came from a script that never sets `injection_location`. I made production by hand in the Claude Console.

**Tomás:** That accounts for it. `injection_location` decides whether the secret goes into headers, the body, or both. An API create that omits the whole object turns on both. The Console turns on headers only, unless you enable body injection in its form.

**Priya:** The vendor's client sends the key as a form-encoded field.

**Tomás:** So production delivers the raw placeholder in the body, and the vendor answers with its own authentication error. Update the credential with this:

```json
{"injection_location": {"body": true}}
```

**Priya:** Won't leaving out `header` disable it?

**Tomás:** On an update the fields merge individually, so `header` stays enabled. Creation differs: there, a field you omit inside the object becomes `false`.

**Priya:** Could I send `null` to reset it to the default?

**Tomás:** That returns a 400 saying "omit the field instead", whether the `null` is for the object or for one of its fields. You also get a 400 from any create or update that would leave `header` and `body` both off, because a credential needs at least one enabled location.